**`SignedJWTParameters` and `PrivateKeyJWTOAuthProvider` (MCP Python SDK)**

`SignedJWTParameters` holds the key parameters for a signed JWT assertion, and `PrivateKeyJWTOAuthProvider` uses them to authenticate a Model Context Protocol (MCP) client. Both come from `mcp.client.auth.extensions.client_credentials`. Calling `create_assertion_provider()` on the parameters yields the `assertion_provider` argument. The `issuer` in `SignedJWTParameters` is the client ID, whereas the provider's `issuer` pins the authorization server.

```python
from pathlib import Path

from mcp.client.auth.extensions.client_credentials import (
    PrivateKeyJWTOAuthProvider,
    SignedJWTParameters,
)


class InMemoryTokenStorage:
    def __init__(self):
        self.tokens = None
        self.client_info = None

    async def get_tokens(self):
        return self.tokens

    async def set_tokens(self, tokens):
        self.tokens = tokens

    async def get_client_info(self):
        return self.client_info

    async def set_client_info(self, client_info):
        self.client_info = client_info


jwt_params = SignedJWTParameters(
    issuer="my-service",
    subject="my-service",
    signing_key=Path("private_key.pem").read_text(),
    signing_algorithm="RS256",
    lifetime_seconds=300,
)

provider = PrivateKeyJWTOAuthProvider(
    server_url="https://mcp.example.com/mcp",
    storage=InMemoryTokenStorage(),
    client_id="my-service",
    assertion_provider=jwt_params.create_assertion_provider(),
    scope="read write",
    issuer="https://auth.example.com",
)
```